**Threshold compaction and its two continuation styles**

Threshold compaction, in beta on select models in the Claude Messages API, writes a summary of older context into a `compaction` block once input tokens hit a trigger. From there, a long conversation can proceed in either of two styles. In the first, the application passes the block back and Claude works from the summary alone. In the second, the request pauses after compaction, and the application inserts recent turns, unchanged in wording, after the `compaction` block before it continues. Both styles use the `compact_20260112` edit and the `compact-2026-01-12` beta header.